Repeated re-authorizing is what Claude is told to avoid when a Sentry organization turns down the user-bound MCP OAuth token in the Sentry triage quickstart for Claude Managed Agents. An org-issued token would work, but it requires `Authorization: Sentry-Bearer`, and `Bearer` is all the vault is able to send. The quickstart's CLAUDE.md therefore has Claude direct the user to "Known limitations" in the README and to the alternative referenced there, which is `sentry-cli`.